**How a paused Managed Agents session gets moving again**

A Claude Managed Agents session that is blocked on approvals resumes once no blocking call is left unresolved. Approved tools execute, although an approved custom tool depends on your application to execute it and send back its result. Refused tools never execute. The agent learns of a refusal through a tool result that reports the rejection and includes the text you supplied in `deny_message`. In this beta product, you deliver each approval or refusal with a `user.tool_confirmation` event.